How the loop ended matters more than the fact that it ended when a client follows a Claude Managed Agents session. Falling out of the loop proves nothing, since the server can close a quiet stream and raise no error. A thrown error does not show that the turn is over either. The question to ask is whether a terminal break fired, meaning `session.status_terminated` or a `session.status_idle` whose stop reason type is not `requires_action`. When none did, the client runs the lossless reconnect routine again: open a stream, list the history, dedupe by ID.